`Anthropic.GoogleCloud` for C# and `@anthropic-ai/google-cloud-sdk` for TypeScript are dedicated packages holding the beta clients for Claude Models on Google Cloud (Anthropic managed). The C# package is added with `dotnet add package Anthropic.GoogleCloud`:

```csharp
using Anthropic.GoogleCloud;

var client = new AnthropicGoogleCloudClient();
```

The TypeScript package is added with `npm install @anthropic-ai/google-cloud-sdk`:

```typescript
import { AnthropicGoogleCloud } from "@anthropic-ai/google-cloud-sdk";

const client = new AnthropicGoogleCloud();
```

The class names differ slightly, as only the C# one ends in `Client`.